A data engineer named Sofia has one shell step in her agent's workflow, a long import script, that should get a different time limit from other tool calls. She asks whether a limit can be set for one call alone. In Anthropic's beta Managed Agents API, the `bash` tool of the `agent_toolset_20260401` toolset accepts an optional number, `timeout_ms`, which is a per-call timeout in milliseconds.

```json
{
  "command": "./import.sh",
  "timeout_ms": 120000
}
```

Here the call is given 120,000 milliseconds, or two minutes. The field's minimum is 0. A value of zero does not mean an instant timeout: when `timeout_ms` is omitted or zero, the call defaults to the runner-wide tool timeout. Sofia therefore needs a positive value to override that shared limit for the import.